**Auto caching and explicit breakpoints on the Claude API**

Auto caching gives a Claude API request one prompt-cache breakpoint, placed after the last cacheable block and sliding forward as the conversation grows. It is enabled by passing `cache_control={"type": "ephemeral"}` at the top level of the request. Explicit breakpoints are `cache_control` markers that you position on blocks yourself, up to four of them. They are the better choice when layers of the prefix change at different rates: an upstream tier, such as a policy manual in the system prompt, can keep hitting the cache even when a downstream tier, such as per-claim context, is different.